A documentary researcher has several hundred files on the history of a shipyard. She wants them condensed into a brief, and she worries about discovering only at the end that the work went in the wrong direction.

For this case, Anthropic's Claude Cowork product guide has a specific recommendation: when a research folder is large, ask Claude Cowork to share its plan before it starts. The reason the guide gives is that the user can then correct course early.

In practice, she connects the folder, describes the brief she needs, and adds a sentence asking Claude Cowork to show its plan before diving in. If the plan leans on the wrong decade or the wrong set of files, she can say so at that point, before any brief has been written.